**Porting note: moving session setup from Python to Go or C#**

A service that starts Claude Managed Agents sessions (beta, header `managed-agents-2026-04-01`) for a self-hosted, sandbox-per-session environment is being rewritten in another language. The Python SDK version contains this call:

```python
session = client.beta.sessions.create(
    agent=agent.id,
    environment_id=environment.id,
    metadata={"input_file": "s3://my-bucket/data.csv"},
)
```

**What changes.** The field that holds file references is written `metadata` in Python. In the Go SDK and the C# SDK it is `Metadata`, with a capital M. Use that spelling both where the session is created and where Go or C# code reads the references back.

**What the call does in any language.** It attaches an S3 path to the new session and nothing more. The file at `s3://my-bucket/data.csv` doesn't appear in the sandbox as a result, so the launch code that stages it must survive the port.

**Why the field can't be dropped.** It may look like an optional label. For self-hosted sandboxes, though, Anthropic doesn't mount files or GitHub repositories, and `metadata` is where you record the location of a session's input data so that your launch code can find it.

**Sessions that need source code.** The same pattern covers repositories. A GitHub repository won't be mounted for you. Put a reference such as a commit SHA in the session's `metadata` (`Metadata` in Go and C#), and have your own spawn script or `--on-work` handler, the code that launches the sandbox for a claimed session, stage the files for that commit.